**The Package/Module CLAUDE.md template**

Package/Module is the CLAUDE.md template that the claude-md-improver skill, from Anthropic's claude-md-management plugin, offers for packages within a monorepo or for distinct modules. It opens with the package name and its purpose. Four sections follow: Usage, holding an import or usage example, then Key Exports, Dependencies with the reason each is needed, and Notes.

````markdown
# <Package Name>

<Purpose of this package>

## Usage

```
<import/usage example>
```

## Key Exports

- `<export>` - <purpose>

## Dependencies

- `<dependency>` - <why needed>

## Notes

- <important note>
````